Protection by your own key on Claude Enterprise begins with data written after the customer-managed encryption key (CMEK) is in place. You learn whether that point has arrived from a check in claude.ai that lasts up to 30 seconds after you submit the Google Cloud KMS key. A failure reads **The encryption key couldn't be added.** and calls for finding the cause before another attempt. Success reads **Encryption key configured.** Click **Done** then, and tell your users which features changed.